Who is in a given workspace, and in which role, can be read from the Claude Admin API: each entry has a `user_id` and a `workspace_role`, and the Python SDK call is `client.organization.workspaces.members.list`. A missing user is added with `client.organization.workspaces.members.add("wrkspc_...", user_id="user_...", workspace_role="workspace_developer")`. For that addition, Claude Console organizations unset `ANTHROPIC_API_KEY` so that the SDK sends the access token in `ANTHROPIC_AUTH_TOKEN`.

```python
client = anthropic.Anthropic()

members = client.organization.workspaces.members.list(
    "wrkspc_01JwQvzr7rXLA5AGx3HKfFUJ", limit=10
)
for member in members:
    print(f"{member.user_id}: {member.workspace_role}")
```